**If I remember correctly, the plugin-dev settings example asks just two things, and Standard is the suggested validation level. Is that so?**

That's correct. The example command create-settings-command.md, from the plugin-settings skill in Anthropic's plugin-dev toolkit, asks two single-choice questions through AskUserQuestion. The first is "Enable plugin for this project?", answered Yes (the plugin will be active) or No (the plugin will be disabled). The second is "Validation mode?", which offers three options. Strict is described as "Maximum validation and security checks", Standard as "Balanced validation (recommended)", and Lenient as "Minimal validation only". Standard is the only option marked as recommended.